A clinical data manager needs to know when one patient counts as finished, when the whole trial counts as over, and what could stop it sooner. Protocols drafted with Anthropic's clinical-trial-protocol skill (anthropics/healthcare repository) answer these three questions in subsection 4.4, End of Study Definition, which has a target of about 20 lines.

According to the skill's instructions to Claude, a participant completes the study on completing the last visit or procedure in the SoA (the protocol's schedule of activities), including final follow-up. The study ends globally when the last participant completes the last visit, at database lock, or on a specific date. Early termination criteria describe the circumstances in which the study might end early: safety concerns, futility, external data, a regulatory decision or a sponsor decision.